**Q: The CA certificate on our Claude Platform MCP tunnel expires soon. Do I have to archive the tunnel and take an outage to swap it?**

No, keep the tunnel. Anthropic verifies the inner TLS connection to your proxy against the CA certificates registered on the tunnel, and up to two can be active at once. With the organization's admin role:

1. On the tunnel's detail page in the Claude Console, under **Certificates**, click **Add certificate** and register the new one beside the old.
2. Redeploy your proxy with the new key pair.
3. Confirm traffic is flowing.
4. Click **Revoke** on the old certificate's row.

A tunnel with no active certificate cannot accept connections, so revoke last. Archiving would stop the tunnel from accepting connections permanently. MCP tunnels are in research preview.